**`RefusalFallbackMiddleware` and its peers: no token, no output yet**

`RefusalFallbackMiddleware` (PHP), `BetaRefusalFallbackMiddleware` (Python), and `betafallback.BetaRefusalFallbackMiddleware()` (Go) are versions of Claude's beta client-side refusal fallback middleware. All three retry a streamed refusal that comes before any output, even when it has no credit token, the value tied to the `fallback-credit-2026-07-01` beta. The TypeScript, C#, Java, and Ruby versions treat that case differently: they make no retry and hand the refusal to your code.